**Timeline: Claude's security and compliance integrations**

**May 21, 2026: the launch.** Anthropic introduced 28 integrations connecting Claude to security and compliance tools. The announcement concerned two products, Claude Enterprise and the Claude Platform. Its stated purpose was to let IT and security teams govern Claude across Anthropic's platform and suite of products in the same way that they govern the other applications in their stack.

**The foundation at launch.** All of the new integrations were powered by the Claude Compliance API. Through this interface, enterprise security and compliance teams get programmatic access to two types of data. One type is conversation content and the other is activity events. The 28 integrations therefore shared a single underlying API, even though they connected Claude to different tools.

**A later update: more than 100 integrations.** Anthropic added an update to the May 21, 2026 announcement, saying that the program had expanded to over 100 security and compliance partner integrations. The update pointed readers to the Help Center for the full list. Two numbers are thus attached to the program: 28 is the count of integrations introduced on May 21, 2026, and over 100 is the count given in the update.

**An open application route.** The announcement also addressed prospective partners. A security, compliance or IT platform that has built a Compliance API integration can apply to join Anthropic's network of integration partners. The invitation is directed at platforms whose integration has already been built.